**Putting a Claude Code plugin on machines without a user request**

Listing a plugin in a marketplace makes it available, but the listing does not install it or switch it on. No field on a `marketplace.json` entry causes Claude Code to install or enable the plugin for someone who hasn't asked. An organization that wants a plugin present across its whole fleet handles this outside the catalog, in managed settings, where an admin uses `enabledPlugins`.